**Q: We've got a CLAUDE.md plus several rule files, and honestly I've lost track of which ones Claude Code really picks up. Is there some way to audit that instead of guessing?**

There is a hook event that suits this: InstructionsLoaded. A hook is deterministic code that Claude Code runs at a fixed point during a session, and InstructionsLoaded fires when a CLAUDE.md or a rule file loads. Attaching code to it is handy for auditing what actually made it into context, as opposed to what you believe should be there. Like other Claude Code hooks, it is registered in a settings file, and running `/hooks` lets you check that the registration took effect.